**Root user, writable disk, app code and Chromium in one image. Acceptable for a Claude browser agent?**

Each of the three should change. For the beta browser toolset in the Claude Python and TypeScript SDKs, run the browser in a dedicated, minimal-privilege container or VM, with a separate one for each session. Inside it, the browser runs as a non-root user, and the root filesystem is read-only where the browser allows that.

Move your application out of the image as well. The code that calls the Claude API holds your API key and the conversation, so it runs outside the browser's container. Once the two are split, the browser no longer shares a filesystem with the toolset, and the rules for remote browsers apply to it.